**Q: Can you give me a concrete example of a fix going through Claude Ship from start to finish?**

Anthropic described one from its Claude Code team. A customer was confused because the Analytics API documentation implied that an Admin key could pull Pro and Team usage. A product manager asked Claude Tag whether a fix was in flight, and Claude Tag opened one. Code Review, Claude Ship's reviewing component, found nothing blocking. A docs reviewer signed off on the change. Claude Approvals, the agent that applies the team's approval policy, passed it. The fix merged that same evening. A human reviewer's sign-off was part of the path alongside the automated steps.